# What a Managed Agents deployment contains

In Claude Managed Agents, a beta feature of the Claude API, a deployment is a configured instance of an agent. It ties the agent to all that is needed for it to run autonomously: an environment, credentials, initial events and, optionally, a schedule. The API represents it as a `BetaManagedAgentsDeployment` object.

Consider a deployment named "Daily order report", whose job is to compile yesterday's orders each weekday morning. Three of its fields point at other objects. The `agent` field is a nested object holding an `id` that begins with `agent_`, the `type` value `"agent"` and a numeric `version`. The environment appears as a single string, `environment_id`, prefixed `env_`. Vaults are listed in the `vault_ids` array, and each entry begins with `vlt_`.

```json
{
  "agent": {
    "id": "agent_011CZkYpogX7uDKUyvBTophP",
    "type": "agent",
    "version": 1
  },
  "environment_id": "env_011CZkZ9X2dpNyB7HsEFoRfW",
  "vault_ids": ["vlt_011CZkZDLs7fYzm1hXNPeRjv"]
}
```

The instruction for the job sits in `initial_events`, an array of events. Here it holds one event of type `user.message`, whose `content` array carries a text block:

```json
{
  "type": "user.message",
  "content": [
    {"type": "text", "text": "Compile yesterday's orders into report.md."}
  ]
}
```

Timing comes from `schedule`, which can be a cron schedule. The order report uses `type` `"cron"`, the expression `0 9 * * 1-5` and the timezone `America/Los_Angeles`, which means 9:00 on Monday through Friday in that zone. When the API returns the deployment, the schedule also includes a `last_run_at` timestamp and an `upcoming_runs_at` array of timestamps.